**Q: I'm setting up a Mac laptop and a Linux workstation for Java work in Claude Code. I believe the Java LSP (Eclipse JDT.LS) plugin needs a JDK and a separately installed binary. Is that correct?**

That's correct. The plugin, which integrates the Eclipse JDT Language Server with Claude Code, has two requirements. The first is Java 17+ in the form of a JDK (Java Development Kit). The second is the `jdtls` binary. On macOS you install the binary with Homebrew:

```
brew install jdtls
```

On the Linux workstation, install `jdtls` through your package manager instead. With the plugin installed, the Java language server activates automatically when you work with `.java` files.